**Searching first or letting Claude search: the deciding question**

Searching first and letting Claude search are two ways for an app to get matching documents to the Claude API. In the first, the app searches once before calling Claude. In the second, Claude calls a search tool that the app runs. An app usually chooses per feature by asking whether one search can find everything that feature's questions need. If yes, searching first is faster, because it takes only one request. If no, letting Claude search gives answers that cover the whole question.